**One value worth saving before each release**

A moving company's developer keeps a text file of upload times for a quote-drafting plugin, hoping it will help him sort things out when a release fails.

A field in Claude Platform's Plugins API serves that purpose directly. Each plugin has a `latest_version_id`. His job should read the plugin and write that ID down before it calls Create a version. If the call later ends in a `5xx` or loses its response, he lists the plugin's versions, and anything newer than the saved ID is a candidate for his upload. He still has to confirm that a candidate is his own before using it.

Without a saved ID, the fallback is to examine versions created since the first attempt. Because these checks are reads, the key needs a read scope along with `write:plugins`.